**Tools of the Zomato MCP server**

The Zomato MCP server, the integration that brings Zomato's food ordering and delivery service into Claude, has 11 tools named on its Claude marketplace listing. In the order the listing gives them, they are:

```
create_cart
checkout_cart
get_saved_addresses_for_user
get_restaurant_menu_by_categories
get_menu_items_listing
get_order_history
get_order_tracking_info
get_cart_offers
get_restaurants_for_keyword
bind_user_number
bind_user_number_verify_code
```

Seven of the names begin with `get_`, two begin with `bind_user_number`, and the remaining two are `create_cart` and `checkout_cart`.